A mobile app agency is setting a single reply-length limit for its code-maintenance agents and is torn between 64,000 and 128,000 tokens. It wants to know how often a model really writes more than the smaller figure in one turn.

Anthropic recorded turn lengths on its internal repository tasks with the output cap, the per-turn token ceiling, at 128,000. Claude Opus 5.5 never passed 64,000 tokens; its longest turn was about 61,000. Claude Fable 5.1 went beyond 64,000 on 2 of 14,331 turns, one of which reached 128,000. Claude Fable 5.2 did so on 7 of 17,750 turns. On work like this, a 64,000-token cap would have covered every Claude Opus 5.5 turn and all but a few turns from the two Fable models. The agency can check its own longest turns against these figures when choosing.